**Migration checklist: leaving Claude Opus 4.1**

Claude Opus 4.1 (`claude-opus-4-1-20250805`) stopped serving on August 5, 2026, the day it was retired, and any Claude API request naming it gets an error. Work through these items to move an application off it.

**Pick the target.** Anthropic recommends upgrading to Claude Opus 5, model ID `claude-opus-5`. Researchers have another route: the External Researcher Access Program takes requests for continued access to Claude Opus 4.1.

**Confirm the platform.** Claude Opus 5 is offered on the Claude API and also through Claude in Microsoft Foundry, Claude Models on Google Cloud (Google managed), Claude Platform on AWS, and Claude in Amazon Bedrock. If you use the Dreams research preview, it has supported Claude Opus 5 since August 1, 2026.

**Update cost comparisons.** A spreadsheet that weighs Claude Sonnet 5 as an alternative should list $2 / $10 USD per MTok (million tokens). On August 10, 2026, that introductory rate became the standard one, and the planned September 1, 2026, increase to $3 / $15 USD per MTok was called off.

**Try requests before editing code.** In the Claude Console, open playground (platform.claude.com/playground), the name Workbench took on August 18, 2026. Every Messages API parameter is supported there, each run shows the complete SDK request alongside the API response, and templates demonstrate features such as web search and code execution.

**Consider mid-conversation tool changes.** This beta lets an application add or remove tools between conversation turns and keep its prompt cache. It launched for Claude Opus 5, Claude Opus 4.8, Claude Fable 5 and Claude Mythos 5, and requests must carry the `mid-conversation-tool-changes-2026-07-01` beta header.